Restarting a service because its error looks like last week's outage can be the wrong move, since a signal that matches a known failure may have another cause. The same risk applies to deleting something or editing a config on the strength of a resemblance. A prompt can require Claude Fable 5 to verify that the evidence really backs that exact action before it runs the command. This evidence check on state-changing commands belongs among the explicit boundaries set for the model.